The Zapier connector for Claude lets a user create an automation by describing it in plain words. Claude then builds the automation, tests it, and turns it on when the user approves. One example description in the connector's marketplace listing is "When a new lead comes in, add it to my CRM and text me." Zapier calls these automations Zaps.